The Sandstone connector, which links Claude to the Sandstone system for legal departments, puts three actions out of Claude's reach. Claude cannot change who has access to the workspace, it cannot touch billing, and it cannot delete records in bulk. The write actions a user may allow when connecting are creating and updating requests, tasks and comments.